The marketing-campaigns skill in anthropics/commerce-agents tells Claude to stage what was asked for and nothing beyond it. A copy refresh carries no budget change, and a budget move carries no new copy. If the operator asked for a draft, it is staged even when a running campaign overlaps its audience, and Claude notes the overlap in its text.